**We're on the Scale tier and keep filling the Claude Message Batches API queue. Is there anything above that, and who do we ask?**

Yes. Limits beyond Scale, which allows 4,000 requests per minute and 500,000 batch requests in the processing queue, fall under the Custom tier. To get them, contact sales through the Rate limits page in the Claude Console, at `platform.claude.com/spending/rate-limits`.

The route is slightly different if you use Claude Models on Google Cloud (Anthropic managed) or Claude Platform on AWS. On those platforms, open the same Rate limits page and use **Request higher limits** if that option appears for you.